Contractors run their own workloads in the same Kubernetes cluster where a concert-hall operator plans to place the pods that connect Claude to its stage-booking tools. The platform lead assumes that those pods check who is calling before they pass a request along.

They don't. In a Claude Enterprise MCP tunnel stack, the proxy is the component that sends requests on to the MCP servers, and it never authenticates its caller. A contractor's process that can reach the proxy can therefore reach the booking servers too.

The Helm chart includes a NetworkPolicy that blocks all ingress to the tunnel pods, but it comes with a condition. It takes effect only where the cluster's network plugin enforces it. The platform lead should find out which plugin the cluster uses and confirm that it does enforce the policy.